**`isolatePeerMachines`**

`isolatePeerMachines` is a Claude Code key whose value `true` restricts a session, so it's an exception to managed settings precedence. Claude Code honors `true` even when a managed source, the settings that your organization deploys, sets `false`. The exception covers three places: the `--settings` flag, the user file `~/.claude/settings.json`, and the project local file `.claude/settings.local.json`.

```json
{
  "isolatePeerMachines": true
}
```